**Q: My coworker and I are on the same kind of Claude plan, but her memory settings look different from mine. Is the newer memory only for certain plans?**

The plan isn't what limits it. Claude's new experience for memory from chats is available on all plans: Free, Pro, Max, Ultra, Team, and Enterprise. A small number of users on those same plans still have the legacy memory experience, which may be why your screens differ. Seeing Settings > Memory, or a "Generate memory from chats" setting in Settings > Your Claude, means you have the new experience. Seeing Memory in Settings > Capabilities, or a "Generate memory from chat history" setting, means you have the legacy one.